**Q: I added my own MCP server to Claude. I assumed any connector could receive files, but Claude tells me the connector is custom. What's wrong?**

Not every connector can. File transfers with connectors, a beta feature for sending files to apps and saving files from them, have two requirements: the app must be in the connectors directory, and its developer must have added file support. Custom connectors and MCP servers you add yourself don't work with file transfers.

When Claude says a connector is custom or can't be confirmed, remove it and add it again from the connectors directory. In an organization, you can ask an Owner or Primary Owner to do that for you.